**Claude 4.7 and later versus Claude Sonnet 4.6 when sampling parameters go away**

Claude 4.7 and later models accept only the default values of `temperature`, `top_p` and `top_k`, so dropping those parameters for Claude API version `2026-10-21` leaves their sampling as it was. Claude Sonnet 4.6 is an example of a model that accepts other values. For it, a request that set a low `temperature` to get more consistent output loses that effect once the parameter is removed, since sampling falls back to the default `temperature` of 1.0.